A quick tool raises, a slow one can't start, or the call names a tool that your code doesn't implement. Under async tools on the Claude Messages API, each case deserves an answer in place of a crash. In Anthropic's Python loop, Claude's response isn't stored yet at that moment, and results of finished slow calls have been collected but not sent, so leaving would drop both. Report the exception's type and message, or the unrecognized name:

```python
{"type": "tool_result", "tool_use_id": tool_use_id, "content": f"Unknown tool: {name}", "status": "failed"}
```

For exceptions, a `try`/`except` on every call other than `wait` produces the `"status": "failed"` block.